**Q: We want to load our Claude Enterprise RBAC groups into a spreadsheet. What details does each group come with?**

In Anthropic's example 200 response for the Claude API's List RBAC Groups endpoint (`GET /v1/organizations/rbac_groups`), each group in the `data` array carries seven fields: `id`, `created_at`, `name`, `role_ids`, `source_type`, `type` and `updated_at`. The sample group looks like this:

```json
{
  "id": "rbac_group_012rppKaSVsmTo6NqRDXQXNF",
  "created_at": "2024-10-30T23:58:27.427722Z",
  "name": "Engineering",
  "role_ids": [
    "rbac_role_016J8xVtKpDq3Wy9ZmN2hR4s"
  ],
  "source_type": "direct",
  "type": "rbac_group",
  "updated_at": "2024-10-30T23:58:27.427722Z"
}
```

Plan your columns with `role_ids` in mind, because it is an array while the other six values in the sample are strings. Access to the RBAC (role-based access control) Groups API is restricted to Claude Enterprise organizations.